**Questions and Answers on the DataGrail Plugin for Claude**

*How is DataGrail described in the Claude marketplace?*
It is listed as a plugin that can be added to Claude, and its one-line description reads "Secure, production-ready AI orchestration for privacy."

*What does the listing say about customer data and control?*
According to DataGrail's marketplace entry, the plugin rests on a "No-Compromise" architecture. The entry says that this architecture ensures zero training on customer data, human-governed actions and single-tenant isolation.

*Which tools concern cookies, tags and consent?*
Five of the plugin's tools, the named operations it provides, fall here. Two are `fetch_cookies` and `fetch_tags`. The remaining three are `get_banner_status`, `get_consent_privacy_policies` and `get_consent_updates`.

*Are there tools for assessments?*
Three names refer to assessments: `search_assessment_templates`, `search_assessments` and `get_assessment_context`. The first names templates, and the second names the assessments themselves.

*What covers inventory and risk?*
The relevant names are `search_inventory`, `search_risks`, `search_processing_activities` and `add_system`. With the three assessment tools, they make a group of seven for assessments, inventory and risk.

*Does any tool deal with feedback?*
One does. The plugin includes `submit_product_feedback`, which is the only tool name that begins with "submit."